**My admin swears they added the connection, but Claude in my Slack thread says it doesn't have it. Did the setup fail?**

Probably not, if the thread was already running. A connection is a service your admin attaches to a channel for Claude Tag (Claude in Slack) to use. Claude isn't notified about one that's added after its session began, so in that thread it won't list or offer the service, although the connection is usable. You have two fixes. Ask Claude to use the service by name, which works even though Claude never announced it, or open a new thread, which picks the connection up automatically.